**Q: A colleague said a fresh Eddie account comes with enough free allowance for roughly two hours of footage. Did she get that right?**

She did. The listing for the Eddie AI plugin in the Claude marketplace states: "New accounts get 500 free credits, about two hours of imported footage." The offer applies to new Eddie accounts, and the allowance is counted in credits, 500 of them. The two-hour figure is approximate and refers to imported footage, meaning the material brought into Eddie, so it describes what goes in and not the running time of the finished cut.